A bounded write surface combined with full audit coverage made one agent's risk acceptable to Anthropic, even though the company did not regard it as free of risk. The worst case its security team could devise involved mildly sensitive log lines ending up in an already locked-down incident channel. Because each action was recorded in the company's SIEM (security information and event management system), surprises would show within minutes instead of weeks. Jason Clinton, Anthropic's Deputy CISO, gives this assessment of the company's incident response agent in "Zero risk isn't the job: a CISO's guide to agentic AI."